Mei runs Claude Code with six MCP servers, each adding its own tools for her mobile app work. An API 400 error says a tool's input schema is invalid, but it gives only `tools.N`, a position in the request's tool list. Her first idea is to delete all six servers and start over.

A narrower approach works. The fix is to remove or disable the one MCP server that declares the invalid schema, and there are two ways to find it:

1. On Claude Code v2.1.216 or later, check each server's log for a line naming a tool whose input schema would be rejected.
2. If no log names one, disable the servers one at a time.

Once Mei identifies the server, she leaves it disabled or removes it. If she maintains that server herself, she can correct the tool's `input_schema` instead.